**Auto-approval or confirmation for memory tool calls on a Bedrock agent**

Calls to the memory tools of a Managed Agents agent on Amazon Bedrock can be approved automatically or held for confirmation. The Anthropic Terraform provider expresses the default for this choice through three optional attributes that carry no fields of their own, named `auto`, `always_ask` and `always_allow`. They belong to `permission_policy`, which sits in `tools.memory_toolset_20261030.default_config` on the `anthropic_beta_bedrock_agent` resource.

```terraform
tools = [{
  memory_toolset_20261030 = {
    default_config = {
      permission_policy = { auto = {} }
    }
  }
}]
```